**Q: We've run OIDC federation for years, so let me check one thing. If `check_jti` is true on an Anthropic federation issuer, tokens with no `jti` get refused, right?**

That isn't what happens: they are accepted. In the `anthropic_federation_issuers` data source of the Anthropic Terraform provider, `check_jti` is a read-only Boolean showing whether the jwt-bearer exchange enforces JTI single-use for tokens from that issuer. Single-use enforcement is replay protection based on the token's `jti` (JWT ID) claim.

The check applies only to assertions that carry a `jti` claim. A token without one is accepted without single-use enforcement, so a true value does not mean that every token from the issuer is limited to one use.